Reading and editing Zoom Contact Center notes map to two classic OAuth scopes whose names end differently, according to the Zoom plugin's scopes reference in anthropics/knowledge-work-plugins. Listing notes, getting a note and listing engagement notes come under `contact_center_note:read:admin`. Updating a note comes under a scope written without the `:admin` ending: `contact_center_note:write`.